**After our upgrade to `anthropic` 1.x (Python), the proxy logs show only `batch` for this header. It used to receive both values. What happened to `nightly`?**

```python
client.with_options(default_headers={"X-Job-Kind": "nightly", "x-job-kind": "batch"})
```

It was overwritten. The 1.x SDK merges header names case-insensitively, so `X-Job-Kind` and `x-job-kind` are the same header, and the later entry replaces the earlier one. Code that relied on two casings producing two header lines now sends just one.

When the receiver needs both values, put them in one comma-joined value under a single spelling:

```python
client.with_options(default_headers={"X-Job-Kind": "nightly,batch"})
```

The same merging applies to `default_headers`, `extra_headers` and `ANTHROPIC_CUSTOM_HEADERS`, so check those for repeated names as well.